# Decision guide: where does this belong in a commerce agent?

The commerce-architecture skill, part of the commerce-builder Claude Code plugin in Anthropic's `anthropics/commerce-agents` repository, lists things not to do when structuring a shopping or merchant agent. Four of them concern placement and can be worked through as questions.

**Is it a cap or a permission?** Then prompt text alone must not enforce it. It belongs in the executor, through which every tool call runs, or in the backend, the one abstract class per role that reaches a deployment's systems.

**Does the rule concern a single tool?** Keep it out of the prompt. A rule that applies while one call's arguments are being filled in goes in that tool's description.

**Does the rule apply on most turns?** Keep it out of skills, which are loaded on demand for the minority of requests that need a multi-step procedure. Its place is the static prompt, built by `build_static_system` in each role's `prompt.py`.

**Would the change make `tools[]` or the static prompt differ from one request to the next?** The skill rules this out and refers to the commerce-prompt-caching skill for the details.

**Is it a tool specific to one business domain?** It does not go into a core package of the repository. A vertical contributes UI through `PresentationExtension`, and everything else it needs stays in its own code.